A machine profile, on macOS, is a profile that the MDM installs for the whole computer rather than for one user account. For Claude Desktop, each Mac should receive exactly one machine profile containing every configuration key. When different groups need different settings, there are two routes: scope machine profiles to device groups in the MDM, or serve per-user configuration from a bootstrap server.